About 150 words, in one or two short paragraphs, is the space that Anthropic's asset-comps skill (anthropics/life-sciences repository) gives for summing up a drug's competitive position. Those words must place the drug in its landscape, name and explain its two or three most direct threats, say who gets to market first and when, identify the patients still open, and note what would alter the picture. Every claim needs support from evidence later in the map, and the summary interprets that evidence without recommending investing, licensing or prescribing. The competitive map template heads this summary Bottom line.